A complete address with no `{model}` placeholder, such as `"https://llm-gateway.example.com/v1/messages"`, is how a self-hosted Claude Managed Agents server locates the Messages route of a model gateway that you run. Give the route's full URL. This form applies when `inference.provider` is `gateway` and `inference.gateway.format` is `anthropic-messages`, and the setting that takes the address is `inference.gateway.url`.